Budget review is coming at a medical-scheduling company, and the finance lead has asked Ingrid whether Claude Code pays for itself. Ingrid is the Primary Owner of the company's Enterprise plan. Counts of accepted code lines mean little to finance, who want something closer to a return on spending.

The Value tab of Claude Code analytics suits this conversation. It summarizes usage and cost data so that an organization can see at a glance what Claude Code is returning. Three figures appear there:

- Estimated productivity lift
- Cost per commit
- Estimated annual value

Ingrid clicks her name in the lower left corner, goes to Analytics > Claude Code (claude.ai/analytics/claude-code) and selects "Value". When she presents the numbers, she describes the productivity lift and the annual value as estimates, which is how the tab labels them.